**Every squad pings our design-system team to ask whether a PR is on-system. I built a /drift-review skill in Claude Cowork. Is it stuck with just me?**

No, you can share it with your teammates. A custom `/drift-review` skill, saved from a design system drift review in Claude Cowork, carries your team's tokens, component map, severity scale and exception list. Once it is shared, every squad gets the same review on every PR, judged by those same standards. The design-system team then stops being the bottleneck for the question "is this on-system."